**Surely `tool_use_limit_reached_error` means no more tool calls in that session? The name says so.**

It doesn't block them. On the primary thread of a Claude Managed Agents session with async tools (beta), scripts that are still open can make new calls after the tool use limit (`tool_use_limit_reached_error`), the compaction limit (`compaction_limit_reached_error`), a `billing_error`, or another `exhausted` error that counts as a stop. An `exhausted` error is a `session.error` event whose `retry_status` has the type `exhausted`. Only two stops make new calls fail, the budget and a refusal, and those failed calls leave no event. One caveat applies after a `billing_error`: the `auto` permission policy can deny a call because of that error.